With Square, the inventory-planner skill in Anthropic's Small Business plugin finds data of the same shape as Shopify's under different names. Sales come from transactions, and stock comes from the inventory counts in the item catalog. The skill warns that Square inventory tracking is often only partially enabled, so Claude checks which items actually have counts before treating a zero as a zero.